Role inheritance on Claude Platform determines which organization roles carry over into workspaces. Organization admins automatically hold Workspace Admin access in all workspaces, and organization billing members automatically hold Workspace Billing access in all of them. Organization users and developers must be added to each workspace explicitly. Workspace Billing cannot be assigned manually, since it comes only from having the organization billing role.